**Rejecting a setting that is outside its allowed values**

When a field in a Claude Code plugin's `.claude/plugin-name.local.md` file may hold only a few specific words, the script should refuse every other value. Listing the permitted words in one branch and adding a catch-all `*)` branch that writes to stderr and calls `exit 1` does this. Plugin-dev's plugin-settings parsing guide demonstrates it on a `mode` field limited to strict, standard or lenient, using bash's `case` statement:

```bash
case "$MODE" in
  strict|standard|lenient) ;;
  *) echo "Invalid mode: $MODE (must be strict, standard, or lenient)" >&2
     exit 1 ;;
esac
```